**SKILL.md only gives a line or two per module. Where's the detailed guidance for scientific-problem-selection?**

Look in the skill's `references/` folder. The scientific-problem-selection skill, part of the bio-research plugin in Anthropic's anthropics/knowledge-work-plugins repository, points to files there that include these seven:

```
references/01-intuition-pumps.md
references/02-risk-assessment.md
references/03-optimization-function.md
references/04-parameter-strategy.md
references/05-decision-tree.md
references/06-adversity-planning.md
references/07-problem-inversion.md
```

The workflow for pitching an idea refers to files 01 through 04. The troubleshooting workflow refers to 05, 06 and 07 along with 04. For strategic questions, the skill directs attention to the complete reference materials in the folder.